**Once a channel is gone from Claude Tag, what decides whether Claude replies to an @mention there?**

Inheritance decides it. A removed channel has no settings of its own, so it inherits whether Claude is on, for example from its Slack workspace. Removing the channel leaves that inherited value unchanged.

When the inherited value is off, Claude stays off in the channel. When it is on, Claude answers the next time someone mentions it. That mention sets the channel up again as a fresh entry: it gets a new ID, has no settings of its own, and has none of the memory that the removal deleted.

The removal is the same in claude.ai and through the Claude Tag API, a beta available to Claude Enterprise organizations only.